`413` from `POST /v1/organizations/plugins` points to size: the request body exceeded 200 MB. It differs from the `400` that the same Plugins API endpoint returns when an upload breaks the upload requirements. A Claude Enterprise organization creating a plugin can use the status to decide what to inspect, the total size of the body for `413` or the upload's conformance to the requirements for `400`.